An `issuer` identical to your issuer URL and a non-empty `keys` value are the two results that confirm Anthropic can get the public keys of an Idira Secure Workload Access (SWA) trust domain for Claude API federation. `keys` comes from requesting `jwks_uri`. Both `jwks_uri` and `issuer` come from the OpenID Connect discovery document, fetched credential-free from beyond your network at your trust domain's `oidc_discovery_url`, for example:

```bash
curl -sS "https://acme.secretsmgr.cyberark.cloud/api/swa/trust-domains/prod.example.com/.well-known/openid-configuration"
```